A training coordinator at a regional theatre, Gareth, has a short slot in the staff development afternoon. He wants the design and marketing staff to think about the different ways AI can figure in their work, and he needs to know how much time to block out.

The Claude Academy lesson "AI roles as Delegation outcomes" takes 30 minutes. It is Lesson 7 of the course "AI Fluency for Creative Work." Within it is a 7-minute video that names the five shapes a Delegation decision tends to take: No AI, Consultant, Tool Builder, Co-Creator and Medium. The video has a summary and a transcript. The lesson also has key takeaways, an exercise called "Where Your Practice Actually Sits," and reflection questions. Gareth should reserve half an hour for the whole lesson, of which the video accounts for 7 minutes.